After switching a call to `client.messages.with_raw_response.create(...)` in order to inspect headers, existing Python code may still expect the usual `Message` with its `content` blocks. No second Claude API request is needed to get it. The Anthropic Python SDK produces the same `Message` that `client.messages.create()` would have given you once you call `parse()` on the raw result.

```python
import anthropic

client = anthropic.Anthropic()
raw = client.messages.with_raw_response.create(
    model="claude-opus-5-6",
    max_tokens=1024,
    messages=[{"role": "user", "content": "Hello"}],
)
print(raw.headers.get("request-id"))
for block in raw.parse().content:
    if block.type == "text":
        print(block.text)
```